**My agent's status messages between tool calls are blank**

*Our UI is meant to show the little "here's what I'm doing next" notes while the agent works through tools. On Claude Sonnet 5.6 they arrive with nothing in them. Is this a bug on my side?*

What you're seeing is the default behavior. On Claude Sonnet 5.6, the model's progress updates between tool calls come back empty by default, and the Claude API raises no error about it. This is one of the changes that can break code written to run Claude Sonnet 5.5 with thinking off. Update how your application reads responses so that it doesn't assume those updates contain text. While you're there, handle responses that start with `thinking` blocks, which Claude Sonnet 5.6 can also return.